**What an approved company settles ahead of setup on Claude Platform**

Will the company accept the terms? Is each organization actually for internal use or for customer use? Which existing organizations need linking, and which new ones need creating? A company on Claude Platform should have all three answers ready after approval and before opening setup in Anthropic's Verification Portal. The usage answer has to reflect what the organization really does. Together they form the preparation for finishing setup of Enterprise Frontier Safeguards (EFS), which is in beta.